**I already have my company's logo as an SVG and just need it at a different size. I assumed the SVG Logo & Icon Maker plugin for Claude only draws new designs from scratch, so it's no use to me, right?**

That assumption is mistaken. With SVG Logo & Icon Maker, Claude can start in either of two ways: it draws the graphic as SVG itself, or it takes an SVG that you already have. Your existing logo fits the second case. Claude exports the graphic at the size you need, as a PNG, PDF or EPS file. It also gives you the SVG code, so the design can be changed later.